**The decoded header of a grant, and claims a verifier doesn't know**

A workload authorization grant in Claude Managed Agents (beta) is a JWT that identifies an agent and its organization to an authorization server. A decoded example header looks like this:

```json
{
  "alg": "ES256",
  "typ": "oauth-wag+jwt",
  "kid": "key-..."
}
```

`alg` must equal the algorithm of the key that `kid` identifies, currently `ES256`, and `typ` must be `oauth-wag+jwt`. In the claims, a verifier should ignore any that it doesn't recognize.